**How a copyable checklist works in an Agent Skill**

The copyable checklist is a feature that an Agent Skill can add to a particularly complex workflow. It consists of `- [ ] Step N: ...` items preceded by an instruction to copy them. Claude places the list in its response and checks off items as it progresses, which helps both Claude and the developer track a multistep workflow.

````markdown
Copy this checklist and track your progress:

```
Research Progress:
- [ ] Step 1: Read all source documents
- [ ] Step 2: Identify key themes
- [ ] Step 3: Cross-reference claims
- [ ] Step 4: Create structured summary
- [ ] Step 5: Verify citations
```
````